The reference file 8d-and-candidates.md, part of the root-cause-capa skill in Anthropic's Claude for Manufacturing plugin, argues that a confidently stated but wrong root cause does more harm than a ranked list, because it closes the investigation. In its account, everyone stops looking, a corrective action is aimed at the wrong mechanism, and that action fails. The next occurrence is then a recurrence after a closed CAPA (corrective and preventive action), which the reference calls "the most serious finding in the vocabulary."